**What happens when Claude Tag calls a host nobody allowed**

A request from a Claude Tag channel to an unapproved host doesn't get through, and what counts as approval depends on the hosting. With Anthropic hosting the environment, the host stays out of reach unless a domain entry, a connector, or the environment's network access setting permits it. In the other setup, the request is refused unless a domain entry or connector permits it, aside from a few cases like the Anthropic hosts allowed by default. That second behavior belongs to a self-hosted Agent Proxy.